**Do I need two calls each run, one for the newest Access Transparency checkpoint and one for the consistency proof?**

One is enough after the first run. The first run fetches from the checkpoint endpoint. Later runs request a consistency proof from the tree size you saved, and that response includes the latest checkpoint along with the proof.

Once its origin line and signatures pass, compare tree sizes to prove that the transparency log (beta) is append-only:

| New tree size | What must hold |
| --- | --- |
| Smaller than saved | Nothing can; the run fails |
| Equal | The root hashes match |
| Larger | The RFC 9162 consistency proof verifies from your saved size and root hash to the new size and root hash |